**Can a minor release of the Anthropic Go SDK break compatibility?**

*The Anthropic Go SDK uses semantic versioning, so a minor version bump can never break my build, right?*

That is mostly right, but it isn't a strict guarantee. The package generally follows SemVer (semantic versioning) conventions, and Anthropic takes backward compatibility seriously. Still, two kinds of backward-incompatible change may ship in a minor version. The first is a change to library internals that are technically public but weren't intended or documented for external use. The second is a change that isn't expected to affect the vast majority of users in practice. If your code calls exported but undocumented internals of the SDK, it falls under the first exception and a minor upgrade could break it.